**Q: I set `fallbacks` on my Claude API request and still got a refusal. Isn't it supposed to retry every time?**

No. Server-side fallback, the beta that retries a refused request on another model (header `server-side-fallback-2026-07-01`), doesn't run a retry in these six cases:

- The fallback model is rate limited or overloaded.
- A workspace rate limit of 0 blocks the fallback model.
- The refusal's category is excluded.
- Default routing has no model for that category.
- A tool-use block is still open in a stream.
- A compaction summary was declined.

What you receive is the refusal from the previous model, and no later entry in your `fallbacks` list runs. Requests that use structured outputs or strict tool use have their own additional cases in which a refusal stands, so keep refusal handling in your code.